The social-content-engine skill in Anthropic's small-business plugin directs Claude to read the shared voice profile before it writes any caption. The file is at this relative path:

```
../../../shared/voice-profile.md
```

Claude is to anchor on the profile's never-dos before each caption, not only before the first one. When no profile exists yet, the instruction is to build one from the owner's own posts and have it confirmed before drafting captions at volume.